A backend developer keeps asking Claude to tidy up configuration code and worries that one day an edit will land in a file holding passwords without her noticing. She wants a reminder to appear at that moment, and she does not want to write the rule from scratch.

The hookify plugin, in Anthropic's GitHub repository anthropics/claude-plugins-official, includes a ready example for this case. Hookify creates hooks from lightweight markdown files that define patterns to watch for and messages to show when those patterns match, so no `hooks.json` editing is needed. The example lives at `plugins/hookify/examples/sensitive-files-warning.local.md` and defines a rule named `warn-sensitive-files`. That rule shows a warning when a file that may contain sensitive data is edited. She can read the example file to see how such a rule is written and use it as the model for her own.